**Stating an agent's role and how to put it to work**

Each agent in a Claude Managed Agents (beta) research team carries a short statement of what it is and what to hand it. The worker is labeled a "Fast, low-cost, read-only researcher" that should be given one well-scoped question. The lead "Plans and synthesizes research", and since the lead also appears on its own roster as `{"type": "self"}`, its statement adds that a copy can be spawned to own one large sub-analysis. Both statements are supplied at creation time, in the `description` argument of the Python SDK's `client.beta.agents.create`.